With a single legal value, a command-line flag gives the user no decision to make. The `ant` CLI v2 for the Claude API (API version `2026-10-21`) applies that reasoning to one beta command: it supplies `file` as the type without being asked, and it still accepts `--type file` from existing commands. The flag that became optional is `--type` on `ant beta:sessions:resources add`.